On Claude Platform, batch processing takes a large number of Messages API requests and runs them as one batch. The work is asynchronous, and it is billed at half the standard price. Both properties matter when choosing the feature: the 50 percent saving comes with requests that are processed asynchronously as a group.